"AI Fluency for small businesses," a Claude Academy course on working with AI through the 4D Framework (Delegation, Description, Discernment, Diligence), runs about 3.5 hours. It contains 1 quiz. In its final part, "Putting it all together," learners plan their next steps and earn a completion badge for finishing the course.